`anthropic:unknown` at the beginning of a `tags.claude_apps` value (a chat and session tag value) means that a member's Claude app sent something that matches none of the tag's values. It appears in Claude Platform's Usage and Cost Analytics API (beta header `analytics-usage-cost-2026-08-24`). To follow up, send another request that filters by the text shown on the row and groups by `actor` in place of the tag. The result identifies whom to ask for the right value.